**Questions and answers: reading OCSF events mapped from the Compliance API**

*What is OCSF, and where does the conversion happen?*
The Open Cybersecurity Schema Framework is an open schema for security events. Security posture activities from Anthropic's Compliance API are mapped to OCSF 1.6.0 in your own pipeline, once they have been read and before they are stored.

*Which attribute holds the activity's identifier?*
That is `metadata.uid`, an exact copy of `id`. The activity's `type` appears the same way in `metadata.event_code`.

*How is the organization identified?*
Two copies are kept, both unchanged. Look in `metadata.tenant_uid` for `organization_uuid` and in `unmapped.organization_id` for `organization_id`.

*Why are there three timestamps?*
Two of them derive from `created_at`. For the RFC 3339 string `2026-11-12T15:04:32.517208Z`, `metadata.original_time` keeps that text exactly, and `time` is `1794495872517`: milliseconds since the Unix epoch, with the fraction cut off. The third, `metadata.logged_time`, records when you stored the activity (`stored_at`), also in epoch milliseconds.

*Which `type_uid` finds a given attestation change?*
For `org_security_control_attestation_updated` activities, which report changes to an organization's attestation for a security control, the `action` field decides.

| To find | `type_uid` | `activity_id` |
| --- | --- | --- |
| `attested` | `300401` | `1` (Create) |
| `changed` or `renewed` | `300403` | `3` (Update) |
| `cleared` | `300404` | `4` (Delete) |
| `lapsed` | `300411` | `11` (Deactivate) |
| Any other action | `300499` | `99` (Other) |

*What shows the action on a `300499` event?*
Its `activity_name` is set to the `action` value.